**Troubleshooting: a feature taught in Claude 101 can't be tried on your account**

**Symptom.** You are working through Claude 101, the Claude Academy course on using Claude for everyday work, and a lesson covers a feature that you cannot try yourself.

**Background.** The course accepts a Claude account on any plan (Free, Pro, Max, Ultra, Team, or Enterprise) and assumes no earlier experience with AI assistants. Hands-on access to a few features depends on your plan or your admin, and each lesson notes where this applies. Read that note first, then check the cases below.

**Cowork or Research is unavailable.** Both require a paid plan. The Pro, Max, Ultra, Team, and Enterprise plans include them. On the Free plan you cannot try either one.

**Enterprise Search is unavailable although you pay for Claude.** A paid plan alone is not enough here. Enterprise Search is offered only on Team and Enterprise, so Pro, Max, and Ultra accounts do not have it, even though those plans do have Cowork and Research.

**Designs, decks, or documents are unavailable on a Team or Enterprise plan.** These are kinds of work that you create and share as artifacts in Claude. On Team and Enterprise plans, your admin controls whether designs, decks, and documents are available, so the question goes to your admin.

**Quick check.** A Max subscriber can try Research but not Enterprise Search. A Team member has a plan that covers Cowork, Research, and Enterprise Search, while decks depend on what the admin has decided.